The `items.execution_identity` attribute of the `anthropic_beta_agents` data source, which describes the execution principal for an agent's runs, has two nested read-only attributes in the Anthropic Terraform provider (public beta). `aws_role` contains `role_arn`, a String holding the IAM role's ARN. `service_account` has no listed attributes of its own.

```hcl
data "anthropic_beta_agents" "all" {}

output "role_arn" {
  value = data.anthropic_beta_agents.all.items[0].execution_identity.aws_role.role_arn
}
```